# Questions from a team adopting the Access Transparency log

These answers concern the transparency log (beta) that Anthropic keeps for eligible customers with Access Transparency enabled. It is an append-only record of Access Transparency events, summarized by signed checkpoints.

**Is verification mandatory?**
It is not. Anthropic maintains the log regardless, and verifying is simply how an organization checks it independently.

**Can someone outside the team check it?**
An auditor can apply the same steps to a sample of events you provide, once given an API key carrying the Activity Feed scope.

**Must we rely on Anthropic's proof endpoints?**
They are only a convenience. The main interface is hash tiles, from which a C2SP tlog-tiles client with ECDSA note key support computes inclusion and consistency proofs on its own. Wrap a generic client so that requests include the `x-api-key` and `anthropic-version` headers, plus the `organization_id` parameter when the key belongs to a parent organization.

**Does a new signing key invalidate the checkpoint we saved?**
The saved checkpoint remains a usable starting point. A consistency proof shows that a later checkpoint extends an earlier one, and it works whichever key signed the saved checkpoint. Verify a checkpoint under the new key along with the proof from yours to it. Since checkpoints commit to the full history, all earlier entries are covered as well.

**What happens to the log if we turn Access Transparency off?**
All of it stays. You can read and verify it through the endpoints you already use.

**And if we turn it back on?**
New events extend the original log instead of starting another. Consistency proofs span the inactive period, so a checkpoint kept from before the pause can still be checked against a later one.